**Oversized files and forgotten files**

After many sessions, an agent's saved notes can develop two problems: some files have grown very large, and others have gone unread for a long time. Size tracking with a cap on growth handles the first problem, while periodic deletion of long-unaccessed files handles the second. Claude only requests operations and your code carries them out, so these safeguards are yours to build. They belong to the security considerations for the memory tool, the client-side Claude API tool that persists files under `/memories`.